Before raising traffic from one workspace, an engineer on Claude Platform might want to read that workspace's rate limits from code and compare them with the organization's. Both can be read from report endpoints, and filters help select the part of interest. This capability is the Rate Limits API. For the endpoint list and the filter options, consult `https://platform.claude.com/docs/en/manage-claude/rate-limits-api.md`.